`content_scan.reason` values in Plugins API responses for Claude Enterprise organizations were spelled according to the request's headers from December 14, 2026, the day the API left beta.

| Request | Example value |
|---|---|
| Sends `ce-plugins-2026-09-01` | `credential-exposure` |
| Omits `ce-plugins-2026-09-01` | `credential_exposure` |

SDK and `ant` CLI releases that sent the beta header received the hyphenated form. A request that left the header out needed a valid `anthropic-version` header. Check any code that compares these values before you upgrade.